"The agent has no permission for invoices, so why did it come back with a token?" asks a developer at a landscaping firm, who expected the login server to refuse.

This is expected when Keycloak accepts workload authorization grants from a self-hosted Claude Managed Agents deployment. An agent whose Keycloak user lacks a role is still issued a token. The only things that stop that token are the audience and scope checks.

For that reason, the realm setup isn't finished inside Keycloak. Its final step is to have the owner of the MCP server, the server that provides the invoice tools, set that server up. Like every other step of the setup, this one can't be skipped: without the audience and scope checks, nothing stops the token of an agent that is missing a role.